**Is there a `function` message type I'm overlooking?**

*I maintain a wrapper over several LLM providers, and my internal format has a separate role for tool output. What does it map to for Claude?*

It maps to `user`. Some APIs keep tool use separate or give it special roles like `tool` or `function`, but the Claude API builds tools into the ordinary `user` and `assistant` messages. A tool call is a `tool_use` block inside an `assistant` message, and your answer is a `tool_result` block inside the following `user` message:

```json
{
  "role": "user",
  "content": [
    {
      "type": "tool_result",
      "tool_use_id": "toolu_01A09q90qw90lq917835lq9",
      "content": "15 degrees"
    }
  ]
}
```

Your adapter should convert each tool-role entry into such a block, setting `tool_use_id` to the `id` of the call it answers.